Five answers shape the recommendation for a new Model Context Protocol (MCP) server: the thing it connects to, its intended users, the number of distinct actions it exposes, any need for user input or rich display in the middle of a tool call, and the upstream service's kind of auth. Claude is told to collect these from the developer before scaffolding. Together the five questions form Phase 1 of `build-mcp-server`, a skill in the mcp-server-dev plugin of Anthropic's claude-plugins-official repository.